**Are self-hosted sandbox workers for Claude Managed Agents generally available yet? I assumed they were GA and only on the direct API.**

Neither assumption holds. Self-hosted sandbox workers, the processes you run on your own hosts to claim Claude Managed Agents sessions from a queue and execute them, are a beta feature. The beta header associated with them is `managed-agents-2026-04-01`.

Availability also goes beyond the direct API. Two platforms offer the feature: the Claude API and Claude Platform on AWS. The status is beta on each of them, so picking the AWS route doesn't get you a generally available version.